Delete project in the Compliance API (Claude Enterprise only), when called on a project in the new projects experience, can remove a Cowork session from which the project's owner opened a chat. Such a chat can stop taking messages. It also cannot be relied on to remain once the call has been made.